Biometric data, emotion detection, political/religious inference, fully automated adverse decisions affecting employment or credit, and uses involving children are five common categories of AI use that a company might refuse automatically. During setup of Anthropic's AI governance counsel plugin, Claude is told to probe them if the user is slow to say which use cases they would stop immediately. The list follows the red lines question in the cold-start-interview skill of ai-governance-legal, in the claude-for-legal GitHub repository.